**What each group write changes, and what it leaves alone**

Four Admin API writes on Claude Enterprise (claude.ai) groups are easiest to learn by their side effects. All four require an Enterprise Admin API key with the `write:rbac_groups` scope. Groups are not available to Claude Console organizations.

Creation produces a name and little else. `POST /v1/organizations/rbac_groups` takes a `name` of 1 to 255 characters and returns a group with `source_type: "direct"`, `role_ids: []` and no members.

Updating has the narrowest effect. `POST /v1/organizations/rbac_groups/{rbac_group_id}` accepts a new `name`, which is the only field it can change. It offers no way to attach a role or to alter who belongs.

Removing a member affects one person's place in one group. After `DELETE /v1/organizations/rbac_groups/{rbac_group_id}/members/{user_id}`, that person is still a member of their organization. Success comes back as `type: "rbac_group_member_deleted"`, and naming a user who is not in the group yields 404.

Deletion reaches furthest. `DELETE /v1/organizations/rbac_groups/{rbac_group_id}` also leaves everyone in their organizations, but two things end for them: the permissions granted by the roles attached to the group, and the group spend limit if there was one. The confirmation looks like this:

```json
{
  "id": "rbac_group_01UvWxYzAbCdEfGhIjKlMn",
  "type": "rbac_group_deleted"
}
```

One exception covers the last three writes. A group with `source_type: "scim"` was provisioned by the identity provider, which owns it, so renaming it, removing one of its members or deleting it through the API returns 400.